A technical project coordinator keeps a spreadsheet of review findings and crosses out the fixed ones by comparing this week's report with last week's by eye.

A resumed review with the Python Claude Agent SDK can report the fixes directly. In the Claude Cookbook recipe "Build a scheduled repository reviewer", the follow-up run resumes the earlier session, and its structured reply, shaped by a JSON schema passed through `output_format`, includes a `resolved` list. The list holds the ids of previous findings that no longer apply. The prompt asks for it explicitly: report the findings that still apply, "keeping the ids you gave them earlier, list in resolved the ids of previous findings that no longer apply".

```python
resolved = string_items(second.payload.get("resolved"))
```

Here `second.payload` is the follow-up's reply and `string_items` is the recipe's helper that collects plain strings from a list. After the zero guard in `app/math_utils.py` is fixed, its finding ids are expected in `resolved`.